In an `anthropic_federation_rule` resource, the `oauth_scope` argument states the scope granted when a workload exchanges its identity token through Workload Identity Federation on the Claude API. Through the API, that argument takes one of two values, `workspace:developer` or `workspace:inference`, and nothing else. Every other scope, `org:admin` included, belongs to a rule that you manage in the Claude Console. A deploy rule for a team's CI workflow fits within the limit:

```hcl
oauth_scope = "workspace:developer"
```